**Q: My reading is that srt's per-command allow lists don't really wall off two commands running side by side in one session. Correct?**

Correct. In Anthropic Sandbox Runtime (srt), these lists are attribution, not a boundary between concurrent commands of one session: a sandboxed process that presents another live invocation's id gets that invocation's allows. The srt README advises registering just before spawning the wrapped command and unregistering when the child exits or never started, because a registration that outlives its command widens the window in which its id is worth presenting. Here `wrapped` is the result of `wrapWithSandbox` called with the same `commandId`:

```typescript
SandboxManager.registerCommandNetworkLists(commandId, {
  allowedDomains: ['registry.example.org', '*.cdn.example.org:443'],
})
const child = spawn(wrapped, { shell: true })
const unregister = () => SandboxManager.unregisterCommandNetworkLists(commandId)
child.once('exit', unregister)
child.once('error', unregister) // the child never started
```